# How to Check the Zoom Video SDK Unity Wrapper Before Implementing a Feature

These steps apply the guidance on Unity compatibility found in the video-sdk skill of the Zoom plugin, a partner-built Claude plugin for Zoom integrations in the anthropics/knowledge-work-plugins repository on GitHub. The wrapper is the Unity package for the Zoom Video SDK, as distinct from the native SDKs for Android, iOS and macOS.

1. **Identify the package.** The plugin's Unity reference names the wrapper download `unity-zoom-video-sdk-0.0.2-beta.zip` and says that it holds the bundle `ZoomVideoSDK.unitypackage`. Compare the files in your project with those two names to see whether you have the release that the reference describes.

2. **List what the feature needs.** Write down every API and every event that the planned code will use.

3. **Validate each item in the wrapper's own reference docs.** The plugin's advice is to do this for each API and event, and to do it before implementation begins.

4. **Allow for gaps.** The reference says to treat the wrapper "as potentially partial feature surface versus native SDKs", meaning that it may expose only part of what the native SDKs offer. Finding a capability in a native SDK does not confirm that the Unity wrapper has it.

5. **Watch for naming differences.** The Zoom plugin warns that some docs and feature names may differ between the wrapper and the native platform references. When a name taken from native documentation does not turn up in the wrapper's docs, the feature could be listed under another name or could be outside the wrapper's surface, so check both possibilities.